**Previewing Claude Approvals rules before enforcing them**

A team that wants to see what its pull request approval rules would decide, without enforcing them yet, writes `mode: observe` at the top level of `.claude/approvals.yml`. That line reaches all of the file's rules. Deleting it returns the file to the default, `enforce`. For finer control, Claude Approvals accepts the same `mode` key on one rule, and a rule without it takes the file's mode. An observed rule neither applies to a file nor covers it, because only enforced rules do.

```yaml
rules:
  - purpose: "Trial rule for infrastructure changes."
    paths: ["infra/**"]
    mode: observe
    verdict: { claude: comments, seats: 2 }
```